The prefix of the key is the quickest clue when the Claude Compliance API refuses with a 403 scope error to return chats, messages, files, artifacts, projects, sessions, organization users, user preferences or group members. `sk-ant-admin01-...` marks a Console Admin API key, and one from the Claude Console's Admin keys page cannot carry the needed scope. `sk-ant-api01-...` marks a Compliance Access Key, which lacks the scope if it was not selected at creation. In both common cases the absent scope is `read:compliance_user_data`.